`/explore-data` is a skill in the data plugin of Anthropic's knowledge-work-plugins repository on GitHub. It generates a comprehensive data profile of a table or an uploaded file, so that the shape, quality and patterns of the data are understood before analysis begins. The command takes one argument, either a table name or a file:

```
/explore-data <table_name or file>
```

The skill's heading in its SKILL.md file reads "Profile and Explore a Dataset".